The `settings` block of `anthropic_beta_claude_tag_slack_workspace`, a resource in the Anthropic Terraform provider (public beta), holds the Claude Tag settings that a connected Slack workspace stores for itself. The block is required, but each of its six attributes is optional: `enabled`, `environment_id`, `guest_policy`, `instructions`, `model` and `reply_mode`. A configuration can set only some of them:

```terraform
resource "anthropic_beta_claude_tag_slack_workspace" "example_beta_claude_tag_slack_workspace" {
  id = "slws_01Hq8TzW5mKc2YbX7vNd4RfJ"
  settings = {
    enabled      = true
    instructions = "Keep replies short."
  }
}
```

Terraform clears a setting that is left out, so the workspace inherits it, and the cleared value cannot be restored.